A roadmap item may be waiting on a vendor, partner or third-party integration; on research or investigation results; on work from a design, platform or data team; on infrastructure work from another feature; or on another feature shipping first because the two share code or a user flow. In that order, these are external, knowledge, team, technical and sequential dependencies. They make up the five dependency categories in the roadmap-update skill, part of the Product Management plugin in anthropics/knowledge-work-plugins.